The Step 9 Quality Check in Task 2 (Financial Modeling) of the initiating-coverage skill, kept in Anthropic's anthropics/financial-services repository, has ten items. Items six through ten instruct Claude to verify that the Excel model has no circular references (Excel will flag them), check for hardcoded numbers in the projections, verify that all cross-sheet links work, test that revenue totals tie across all tabs, and review formatting and presentation.